**I heard Claude can think through an approach and show it before it starts editing code. Which tool calls correspond to that in the TypeScript Agent SDK?**

You're describing plan mode, in which Claude does its research and presents a plan before it makes changes. A pair of tools moves Claude in and out of it. `EnterPlanMode` enters the mode and needs no arguments, since its input type is empty:

```typescript
type EnterPlanModeInput = {};
```

`ExitPlanMode` is the counterpart that leaves plan mode. If you watch tool calls by name, those two mark the entry and the exit. You may notice an optional `allowedPrompts` field on the `ExitPlanMode` input type; that field is deprecated and Claude Code ignores it.